**The output store of a dreaming session**

The output store is the new, separate memory store that a dreaming session produces in Claude Managed Agents, where memory stores are in beta. Dreaming gathers fragmented content and consolidates it there, leaving the original store unmodified. Two follow-up steps belong to the developer: switch sessions over to the output store, and afterwards archive or delete the original. Archiving cannot be undone, and deleting permanently removes the original's memories and versions.